Two calls in the Claude Enterprise Spend Limits API end up writing an identical per-user spend limit row, yet only one of them closes out the member's increase request. Setting the limit directly through `POST /v1/organizations/spend_limits` does not move the request out of `pending`. An admin who wants to grant the higher limit and resolve the request should instead call `POST /v1/organizations/spend_limit_increase_requests/{id}/approve`, with the request's ID in the path.